**Recovering a partly blank Claude Code screen**

Pressing Cmd+K can leave the Claude Code interface partially blank. Version 2.1.83, released March 25, 2026, supplied a recovery: a key that wiped the screen and forced everything to be redrawn, namely `Ctrl+L`. Users who wanted to empty the prompt input rather than repaint the display were pointed to `Ctrl+U` or double-Esc.